**Q: Our product is a multi-turn chat on the Claude Messages API. To resume a cut-off streamed reply on turn eight, is it enough to send the newest question plus the partial answer?**

That two-message request fits a single question, but a longer chat needs more. The resume call is a new request, and it must also contain the earlier messages of the conversation. Put the prior turns in `messages`, along with the user message holding the latest question and the extra user message that carries the saved text and asks Claude to continue from where it left off. Then stream the remainder and join it to what you saved. The technique applies to text only, on Claude 4.6 and later models.